Priya runs onboarding for a logistics company, and she wants a way to look up training material from inside Claude instead of opening a separate site each time a new hire asks what to study. A colleague tells her to check the Claude plugin marketplace, where partners list what they offer.

The entry she needs is Udemy Business, found at claude.com/marketplace/plugins/udemy-business. Its tagline states the purpose in five words: "Search and explore skill-building resources." That matches her goal, since her task is finding material that builds skills and looking through it.

To get it, she opens the Udemy Business page in the marketplace and selects "Add to Claude," a link that opens in a new tab. The same page carries Udemy's description of the product and the names of the tools that the plugin provides.